**Q: I've been telling staff that every Config change in Claude for Government needs a Claude Desktop restart, and that they can put it off indefinitely. Is that accurate?**

Both parts need adjusting. Most changes do take effect when the member restarts the application, but not all: on Claude Desktop 2.2553.0 and later, a few settings, such as the **Claude Desktop banner**, take effect in a running application with no restart. Postponing has a limit as well. Claude Desktop prompts the member to restart, and once the deadline set by **Restart deadline for configuration changes** has passed, it requires the restart. Check which Claude Desktop version your staff run before promising that a banner change will show up without restarting.